A busy associate finds the bracketed markers and the header on contract memos cluttering, and asks to have them switched off so drafts look cleaner.

Those items are guardrails in the commercial-legal plugin from Anthropic's claude-for-legal repository, whose outputs are drafts for attorney review. When a user asks `/commercial-legal:customize` to turn off a guardrail, such as dropping the `[review]` flag, skipping the privilege header or removing `[verify]` tags, the skill tells Claude to explain what the guardrail protects against and to confirm that the user understands the trade-off.

The skill is firmer about three of them. It states: "The `[review]` flag, source attribution tags, and `[verify]` tags on cited statutes are load-bearing and should not be removed." The associate should expect that explanation, and should know the skill says those three should stay.